**How the `resized_size` Python function works**

`resized_size(width, height, max_edge, max_tokens)` calculates the size, before padding, to which the Claude API resizes an image. It returns a fitting image unchanged, swaps the sides of a portrait image, and otherwise binary-searches for the largest width that fits. Pass 2576 and 4784 for Claude 4.7 and later models, or 1568 and 1568 for others. A port to another language must keep `round()` sending exact halves to the even neighbor, as the API does.

```python
import math

def resized_size(width, height, max_edge, max_tokens):
    def fits(w, h):
        return (math.ceil(w / 28) * 28 <= max_edge and math.ceil(h / 28) * 28 <= max_edge
                and math.ceil(w / 28) * math.ceil(h / 28) <= max_tokens)
    if fits(width, height):
        return width, height
    if height > width:
        h, w = resized_size(height, width, max_edge, max_tokens)
        return w, h
    aspect = width / height
    lo, hi = 1, width  # lo always fits; hi never fits
    while lo + 1 < hi:
        mid = (lo + hi) // 2
        if fits(mid, max(round(mid / aspect), 1)):
            lo = mid
        else:
            hi = mid
    return lo, max(round(lo / aspect), 1)
```